A city library's catalog system calls Claude from several small services, and the one that suggests subject keywords has been returning nothing since late April 2026. Nobody remembers which model it uses.

The Usage page in Claude Console answers that. Clicking **Export** downloads a CSV of usage broken down by API key and model, which helps locate services tied to deprecated models. Here the keyword service turns out to use `claude-3-haiku-20240307`, Claude Haiku 3. Anthropic deprecated that model on February 19, 2026 and retired it on the Claude API on April 20, 2026. After retirement, requests fail, and the Messages API returns a 404 `not_found_error`.

The recommended replacement for Claude Haiku 3 is `claude-haiku-4-5-20251001`. The developer swaps in that ID and compares its keywords with earlier catalog entries.